`/compliance` is the pre-check skill in Anthropic's Claude for Financial Advisors plugin. It reviews client-facing material against the SEC Marketing Rule, antifraud, books-and-records and Reg BI (Regulation Best Interest). Three things come out of the check: a findings table, suggested disclosures and a clean redraft. If the advisor asks it for a draft, the skill writes one to the checklist's standard and puts it through the same review.